**Worked Example: A Contract Review Through the General Legal Connector**

Suppose an operations manager is discussing a vendor contract with Claude and decides that an attorney should look at it. The manager has added the General Legal connector from the Claude marketplace. That connector lets users send contracts for attorney review, reply to the attorneys' questions, and get back redlined documents, which show proposed edits marked on the text, without leaving Claude.

**Opening.** General Legal says that new legal projects can begin from the conversations and workflows a user is already in. The manager opens a matter, meaning a project with the firm, from the same conversation and submits the contract. According to General Legal, the counsel reached this way is the same counsel that the firm otherwise provides.

**Back and forth.** The manager asks a question about one clause. When the attorney leaves comments, the manager responds to them through Claude.

**Finish.** The manager downloads the redlined document, again through Claude.

The connector has eight tools, which are the operations it makes available in Claude. Sorted by the verb that begins each name, they are:

- **start:** `start_deal`
- **upload:** `upload_document`
- **confirm:** `confirm_upload`
- **list:** `list_contracts`, `list_deals`, `list_thread_messages`
- **reply:** `reply_to_thread`
- **download:** `download_contract`

Three of the eight names begin with `list`, and each of the other five verbs appears at the start of one name. The example covers the four actions that General Legal names for the connector: opening matters, asking questions, responding to an attorney's comments, and downloading the redline.